**Why detaching first is the wrong way to swap EFS buckets**

Removing the old bucket before adding its replacement creates a risk: new Sealed Safety Data can be sent to Anthropic-managed storage. With Enterprise Frontier Safeguards (EFS), a beta feature, a swap through the Admin API starts with the replacement instead. Once it has been registered and activated, a single attach request carries its ID. That request also updates the destination for Transcripts and Safety Cases when it still points at the old bucket, which you do by giving `transcripts_storage` the new ID.